Before committing to a design, the lead engineer of a language-learning app has three questions. She wants an agent to draft new vocabulary quizzes each Monday with no one pressing a button. Is there a built-in way, is it generally available, and does it work on the cloud her company uses?

Scheduled deployments cover this. They are part of Claude Managed Agents and let an agent start sessions autonomously on a cron schedule. The feature is in beta on every model, so no choice of model makes it generally available. Requests need the beta header `managed-agents-2026-04-01`.

Three platforms offer it, each in beta: the Claude API, Claude Platform on AWS, and Claude Models on Google Cloud (Anthropic managed). In the Python SDK the calls sit under `client.beta.deployments`, for example `client.beta.deployments.run(deployment.id)` to try the quiz job once by hand.